**Model API key (MongoDB Atlas)**

A model API key is the credential that gives access to Voyage AI models, such as the `voyage-4` embedding model. It is created in MongoDB Atlas:

1. Sign up for a MongoDB Atlas account, or log in to an existing one.
2. Inside an Atlas project, select **AI Model APIs** in the navigation bar.
3. Click **Create model API key**.
4. Name the key and click **Create**.

Claude Platform developers meet this key when they choose Voyage AI for embeddings, since Anthropic has no embedding model of its own.